**Telling remote web sessions from the local CLI in a Claude Code hook**

A hook script that should behave differently on the web than in a local terminal can check a single environment variable. Remote web environments give it the string `"true"`, while the local CLI leaves it unset, so compare against `"true"` and don't expect a value locally. The variable is `$CLAUDE_CODE_REMOTE`.

```bash
if [ "$CLAUDE_CODE_REMOTE" != "true" ]; then
  echo "not a remote web environment"
fi
```